Token counts puzzled the developer of a brewery's batch-tracking agent. The agent runs on Claude Opus 5.6 through the Messages API, pulling fermentation readings one tank at a time. Its final answers are short, yet both output and input usage climb as the lookups go on.

The explanation is interleaved thinking, which means Claude reasons between tool calls. It is part of adaptive thinking and is on by default in the Messages API. Whatever Claude thinks after a tank reading is first billed as output. That same reasoning is then billed as input for the remainder of the turn.

An estimate built only from the prompt, the tool results and the final reply misses both charges. The developer should count each round of thinking as output when Claude produces it, and as input from that point until the turn ends.